**Q: This round I want my Claude app's latency down without hurting quality, and the tool schemas can't be touched. How do I get that across to the subagent proposing changes?**

Write all three constraints into the analyzer subagent's prompt. Each hill-climbing round has one target metric with a stated direction, guardrail metrics that must not regress, and an off-limits list. The template is:

> This round's target is `<metric>` (`<higher|lower>` is better); `<guardrail metrics>` must not regress. The off-limits list is: `<...>`.

For your round, the target is latency with lower being better, the guardrail is the quality score, and the tool schemas go on the off-limits list. On round 1, the target is the goal agreed at the start.